**curl command for listing a telemetry destination's workspaces on the Claude API**

*Need a quick curl for this against api.anthropic.com. Also, is the version header mandatory?*

This request calls List Telemetry Destination Workspaces on the Claude API:

```bash
curl https://api.anthropic.com/v1/organizations/telemetry_destinations/$DESTINATION_ID/workspaces \
    -H 'anthropic-version: 2026-10-21' \
    -H "Authorization: Bearer $ANTHROPIC_API_KEY"
```

Set `$DESTINATION_ID` to the destination's `tdst_...` ID and `$ANTHROPIC_API_KEY` to your key, which is sent as a bearer token in the `Authorization` header. The `anthropic-version` header is optional for this endpoint; the command above sends it with the value `2026-10-21`. With no query parameters, you get the first page of up to 20 entries, newest first. Claude Platform on AWS and Google Cloud (Anthropic managed) use different URLs and authentication.